**Visibility into the prompts employees write**

A security administrator at a furniture company runs Zscaler. Staff have just received Claude Enterprise, and his dashboards tell him nothing about what people type into it.

Zscaler's integration with the Claude Compliance API closes that blind spot. It provides deep visibility and granular control over every Claude prompt created by an enterprise user.

The product matters here. For Claude Enterprise, the Compliance API provides conversation content, including chats, uploaded files, and projects. For Claude Platform, prompts and model responses are not available through the Compliance API; it offers activity feed events instead.

To get started on Claude Enterprise, the Primary Owner enables the Compliance API from Organization settings > API, a step no other role can take. An access key is created with "+Create key" under Keys, and the administrator connects by following the Zscaler setup guide.